While prototyping a recipe-planning assistant, a team registered three Amazon S3 buckets with Anthropic. Its cleanup script removes one registration instantly, and the other two are refused.

Each registration is an External Storage, Anthropic's record of a customer-owned bucket for Enterprise Frontier Safeguards (EFS, in beta). In the Python SDK the Admin API delete looks like this:

```python
client = anthropic.Anthropic()

client.beta.organization.external_storage.delete(
    "estrg_01SDCCSbTxrXDpWc1phhtcfK"
)
```

When the bucket's status is `pending_configuration` or `available`, Anthropic deletes the record at once, which explains the first result. When the status is `active`, a workspace is set to use the bucket and Anthropic refuses the delete. The team detaches that bucket from each workspace, which makes it `draining`, a status with a slower delete process.

A refusal can also come from the organization's policy. As long as the policy lists the bucket, Anthropic declines the delete, so the bucket must be removed from the policy first.